**Checking on a Claude Code session that runs in the background**

There are two ways to find the status of a background session in Claude Code. You can read its row in agent view, or attach to the session so that a terminal implementing the OSC 7501 Program Status Protocol displays the state. The attached route works only with Claude Code v2.1.326 or later. A background session may keep running an older version even after you update Claude Code. In that case, the shell command that restarts it is `claude respawn <id>`.